A senior engineer at a small travel company has trained his team on one way of sending prompts to the model that runs on an iPhone. Marcus now wants the app to use Claude as well, and he worries that everyone will have to learn a second interface.

Anthropic's Swift package for Apple's Foundation Models framework, announced in beta on June 9, 2026, addresses that worry. With it, developers call Claude through the same `LanguageModelSession` API that they use for Apple's on-device model. `LanguageModelSession` is the interface in the Foundation Models framework that his team already knows.

In practice, Marcus's developers bring in the Swift package and keep working with `LanguageModelSession`, whether a request is meant for Apple's on-device model or for Claude. The package is in beta.